# The Freeform Breakout: A Blank Starting Point in the Agent SDK Workshop

Anthropic's `agent-sdk-workshop` repository includes several breakouts, which are hands-on exercises for building an agent. Most of them hand the participant a pre-configured starting point. The tools are already selected, a prompt is already written, and mock data is supplied.

One breakout, called Freeform or "Build Your Own", works differently. It is intended for participants who arrive with their own use case in mind, and it offers a blank canvas with the full component library available. Nothing in it is pre-selected. Its `config.py` file consists of commented-out stubs and an empty system prompt.

This arrangement gives more freedom in exchange for more work. Three jobs that the other breakouts have already done fall to the Freeform participant:

1. **Choosing components.** The participant picks tool categories (named groups of tools, such as `knowledge` or `schedule`) and sub-agents (such as `verifier` or `writer`).
2. **Writing the system prompt.** The prompt starts empty and is written from scratch.
3. **Supplying data.** The participant either copies mock data from another breakout or writes their own.

The third job has a constraint and a shortcut. Each tool category expects its data as JSON files of a particular shape, so hand-written data has to match the categories that were chosen. The fastest path is to `cp` the data directory from a breakout that is close to the intended use case and then edit the copy.